**Q: I'm fairly new to Go. After updating the Claude SDK to v2, passing `anthropic.NewBetaTextBlock("Be brief.")` to `NewBetaSystemMessage` no longer works. What does it want?**

System messages have their own block types in Go SDK v2 (API version `2026-10-21`). In beta, `BetaSystemMessageParam.Content` is a `[]BetaSystemMessageParamContentUnion`, whose elements can be `text`, `tool_addition`, or `tool_removal` blocks, and `NewBetaSystemMessage` expects blocks of that union type. Build the text block this way:

```go
// Before (v1)
anthropic.NewBetaTextBlock("Be brief.")

// After (v2)
anthropic.BetaSystemMessageParamContentUnion{OfText: &anthropic.BetaTextBlockParam{Text: "Be brief."}}
```

Outside beta the type is simpler: `SystemMessageParam.Content` is a `[]TextBlockParam`.